**Q: About to restart for workload authorization grants. Could anything silently override my hostname edits, and what do I look for afterward?**

Check for `CMA_MCP__ALLOWED_HOSTNAMES`. On a self-hosted Claude Managed Agents server, that variable wins over `mcp.allowed_hostnames` in the settings file whenever it is set, and an empty value still counts as set. If it's there, update the variable along with the file. Once you restart to turn on workload authorization grants (beta), which get each agent an OAuth access token, go through the servers one by one. Each has to log three things: your `mcp.allowed_hostnames` list, the message `workload authorization grants are signed`, and `cma-server listening`. Compare the logged list with the hosts and ports that you meant to allow.